Organization webhook endpoints are capped at 32 for each organization. The feature is in beta on the Claude API and is managed through the Admin API under `/v1/organizations/webhooks`. Any request that would give the organization more than 32 endpoints fails with a `400`. A single endpoint can subscribe to several event types through its `enabled_events` list, so you don't need a separate endpoint for each type.